**How to prepare the design step in `rfq-to-quote`**

The `rfq-to-quote` skill in Anthropic's Claude for Manufacturing plugin runs a design step that builds an internal estimating model in Autodesk Fusion where Fusion is connected. It directs Claude to load particular reference files for that work, each at a set moment.

1. **Load `reference/design-step.md` for steps 7 and 8.** This file describes the design paths, the build, the integrity check and Gate 3, the approval gate at which the estimator confirms or declines the model. Step 7 follows one of four paths: C2 builds from the drawing, B adapts a prior part's model, A works from text specifications and yields a ROM (budgetary, never a firm quote), and C1 starts from a STEP file and is labelled unverified.

2. **Read `../design-space-explore/reference/cad-adapter.md` before the first Fusion call in step 7.** It documents three kinds of call: create-from-scratch, save-as-new and STEP import. It also records the connector behaviors that break those calls.

3. **On path B, add `../design-space-explore/reference/adapt-prior-model.md`.** Its procedure is to open the prior part's model, apply the changes, save the result as new and never overwrite the original. A request to update the prior model in place is to be declined in one line, since the adapted model is always a new document. When no prior model is available, path B falls back to C2, builds from the drawing in a new document, and states the reason.

An integrity check runs before and after every CAD step. Should foreign geometry appear in the Fusion document, step 7 fails for that line and the user is asked to restart Fusion.